**Add secret: steps for the Admin or User role**

**Add secret** saves an API credential as a network secret on your own Claude Code cloud environment. With the Admin or User role on a Team or Enterprise plan:

1. Select the environment's **Network secrets** row.
2. Select **Add secret**.
3. Fill in **Host**, then set **Secret type** to **Token** (a key that travels in a request header) or **Username and password**.
4. Save with the form's **Add secret** button.

A token is pasted into the **Token** field. When the header isn't `Authorization`, change **Header** to its name, such as `X-Api-Key`.